A reporting analyst at an appliance repair company is building a weekly summary from Zoom Contact Center. She needs to look up the dispositions her center has defined and the sets they are grouped into, with no intention of editing them.

The permission for this is the classic OAuth scope `contact_center_disposition:read:admin`. Scopes are named permissions that an app requests from Zoom. The classic scopes reference in the Zoom plugin for Claude (`anthropics/knowledge-work-plugins`) describes this one as "View your contact center disposition information" and lists four associated APIs:

- Get a disposition
- List dispositions
- Get a disposition set
- List disposition sets

All four are lookups, which matches her report. She adds `contact_center_disposition:read:admin` to the app, lists the dispositions and sets, and fetches a single one when she needs its details.